Your Anthropic account team can tell you where Access Transparency is on. Access Transparency records Anthropic personnel access to covered data. On Claude Platform on AWS it turns on per workspace, when you enable the Enterprise Frontier Safeguards (EFS) beta or attach a customer-managed key. Because it can't be turned off once active, ask the account team which of your organizations and workspaces already have it.